**Worked example: mapping a file's life to Zoom Docs API calls**

Suppose a developer plans an integration that creates a Zoom Docs file, shares it, inspects it, exports it and finally deletes it. The developer takes the paths from `zoom-docs.md`, the Zoom Docs reference in the rest-api skill of the Zoom plugin (Anthropic's knowledge-work-plugins repository). That file exists for endpoint discovery and inventory, and its methods and paths are generated from the official Zoom API Hub `paths` object.

The plan, with each operation ID beside its call:

```
POST   /docs/files                          CreateDoc
POST   /docs/files/{fileId}/collaborators   AddCollaborators
GET    /docs/files/{fileId}/collaborators   ListCollaborators
GET    /docs/files/{fileId}                 QueryFileMetadata
PATCH  /docs/files/{fileId}                 ModifyMetadata
GET    /docs/files/{fileId}/children        ListAllChildren
POST   /docs/exports                        Createafileexport
GET    /docs/exports/{exportId}/status      Getfileexportstatus
DELETE /docs/files/{fileId}                 DeleteFile
```

`CreateDoc` makes the new file. `AddCollaborators` adds collaborators to it, and `ListCollaborators`, a GET on the same path, returns the list of them. `QueryFileMetadata` reads the file's metadata and `ModifyMetadata` changes it, while `ListAllChildren` lists all children of the file. For the export, `Createafileexport` creates it and `Getfileexportstatus` reports its status, addressed by `{exportId}` rather than `{fileId}`. `DeleteFile` ends the sequence by deleting the file.

For orchestration patterns, the reference points the developer to the skill's `../examples/` directory. It also says that the directory is not the canonical source of path names, so the paths in the plan come from the inventory.